`PreToolUse`, `PostToolUse` and `PostToolUseFailure` are Claude Code hook events that surround a tool call. `PreToolUse` fires before the call executes and can block it. `PostToolUse` fires after the call succeeds, and `PostToolUseFailure` fires after it fails. `EndConversation` calls skip both `PreToolUse` and `PostToolUse`. This configuration registers a command hook, a user-defined script that Claude Code runs automatically, on `PreToolUse`:

```json
{
  "hooks": {
    "PreToolUse": [
      {
        "matcher": "Bash",
        "hooks": [
          {
            "type": "command",
            "if": "Bash(rm *)",
            "command": "${CLAUDE_PROJECT_DIR}/.claude/hooks/block-rm.sh",
            "args": []
          }
        ]
      }
    ]
  }
}
```